**Q: I have a Claude Tag bundle open in the admin settings. How do I point it at Slack, a workspace or a channel from here?**

On the **Bundles** tab at `claude.ai/admin-settings/claude-tag`, open the bundle and find **Where it applies**. The steps depend on the target:

1. For all connected workspaces and channels, turn on the switch for **Slack**.
2. For one workspace, turn on that workspace's switch.
3. For a single channel, select **Add place**, pick the channel under **Where**, and select **Add**.

Whichever you chose, finish by selecting **Save changes**. Take care with public channels: a bundle attached to one grants its access to anyone who joins, so keep elevated credentials in private channels. The change takes full effect only in new threads.